**What fields can an entry in Claude Code's `sandbox.filesystem.ask` have?**

This setting, available in Claude Code v2.1.354 or later, lists paths that need your approval before sandboxed commands use them. Each entry is either a plain path string or an object with a `path` field. An object can add three optional fields:

- `access`: set it to `"write"` so that only writes are blocked.
- `reason`: text displayed in the permission prompt. Claude Code ignores it in project and local settings.
- `yesLasts`: set it to `"session"` to take away the option of saving the approval for later sessions.

```json
{ "path": "~/Reports", "access": "write", "yesLasts": "session" }
```

Strings and objects can share one array.